**Q: New admin here. Even with sec-default in place, a user can still export `PATH` or `LD_PRELOAD` before starting Claude Code, and our managed hooks will inherit that, won't they?**

They will. The README for Claude Code's sec-default mod states that a person still decides the environment Claude Code starts in. `PATH`, `LD_PRELOAD` and `CLAUDE_CODE_SHELL_PREFIX` are theirs to set before launch, and in their own settings files too. A managed hook, meaning one the organization defines, starts from that environment like every other child process. The way for an organization to pin variables its hooks rely on is to set them in `env` in managed settings.